**How to launch one sandbox per session from the Python SDK poller (Claude Managed Agents, beta)**

When you want your own code to claim self-hosted work in place of `ant beta:worker poll --on-work`, use an SDK poller. Python has `work.poller()`, TypeScript has `new WorkPoller()`, and Go has `environments.NewWorkPoller()`. The poller watches the environment's queue and yields each claimed session. Starting the sandbox is up to you.

1. Read the environment key from `ANTHROPIC_ENVIRONMENT_KEY` and pass it as the `auth_token` of `AsyncAnthropic`.
2. Iterate over the poller with `auto_stop=False`, since the stop call belongs to the sandbox you launch.
3. For each item, a `BetaSelfHostedWork`, forward the session details and the per-session secret.

```python
import asyncio
import os

from anthropic import AsyncAnthropic
from anthropic.types.beta.environments import BetaSelfHostedWork

SANDBOX_ENV = (
    "ANTHROPIC_ENVIRONMENT_ID",
    "ANTHROPIC_WORK_ID",
    "ANTHROPIC_SESSION_ID",
    "ANTHROPIC_WORK_SECRET",
    "ANTHROPIC_BASE_URL",
)


async def launch_container(work: BetaSelfHostedWork) -> None:
    env = os.environ | {
        "ANTHROPIC_WORK_ID": work.id,
        "ANTHROPIC_SESSION_ID": work.data.id,
        "ANTHROPIC_WORK_SECRET": work.secret or "",
    }
    forward = [arg for name in SANDBOX_ENV for arg in ("-e", name)]
    launcher = await asyncio.create_subprocess_exec(
        "docker", "run", "--rm", "--detach", *forward, "your-image", env=env
    )
    await launcher.wait()


async def main() -> None:
    environment_key = os.environ["ANTHROPIC_ENVIRONMENT_KEY"]
    environment_id = os.environ["ANTHROPIC_ENVIRONMENT_ID"]
    async with AsyncAnthropic(auth_token=environment_key) as client:
        async for work in client.beta.environments.work.poller(
            environment_id=environment_id,
            environment_key=environment_key,
            auto_stop=False,
        ):
            await launch_container(work)


asyncio.run(main())
```

Three values come from the work item: the work ID from `work.id`, the session ID from `work.data.id`, and the secret from `work.secret`, with an empty string as the fallback. The environment ID comes from the host. `ANTHROPIC_BASE_URL` is forwarded only when the host has it set. You can swap `docker run` for a launcher of your own and keep the same five names. The worker inside the container authenticates with the secret, so neither the environment key nor an API key appears in the list.